**Approved, conditional, never, or not present**

Four answers are possible when someone asks how a team's AI use case registry treats a category of AI use: it is approved, it is conditional, it is marked never, or it is not present in the registry at all. Finding which of these applies is how the use case category of a proposed practice gets checked when a user describes that practice in direct query mode. The lookup is performed by the `policy-monitor` skill of the AI Governance plugin, `ai-governance-legal`, published in the anthropics/claude-for-legal repository.